Librarians at a publishing house keep copying results from the company's internal search service into their chats with Claude. Oksana, the systems administrator, already delivers an add-on by copying its folder to each computer running Claude Desktop on 3P, and she wants the search connection to travel with it.

A plugin in the organization plugins directory (`org-plugins/`) can carry MCP servers. Oksana adds a `.mcp.json` file at the top of the plugin's folder and lists each server by name under `mcpServers`:

```json
{
  "mcpServers": {
    "internal-search": { "type": "http", "url": "https://mcp.example.corp", "oauth": true }
  }
}
```

Here `internal-search` is the server's name, and the entry describes a remote server reached over `http` with `oauth` turned on. If the server doesn't show up, the **MCP servers** section of the Claude Desktop diagnostic report says why.